From 3 to 7 web searches is the range each researcher subagent should conduct in the research agent of Anthropic's claude-agent-sdk-demos repository. Claude is told to spawn these researchers for each subtopic, and the searches are meant to focus on "authoritative, recent sources (2024-2025)". These instructions make up the Parallel Research step, the second in the strategy of the demo's `/research` slash command.